**Code review: a script that fetches Workspace members**

A teammate submitted this call to List Workspace Members, a beta organization endpoint of the Claude API:

```bash
curl "https://api.anthropic.com/v1/organizations/workspaces/members?workspace_id=$WORKSPACE_ID&limit=5000" \
    -H "Authorization: Bearer $ANTHROPIC_API_KEY"
```

**Comment 1, blocking.** The Workspace ID is in the wrong place. `workspace_id` is a path parameter, the only one this endpoint has, and it is a string holding the ID of the Workspace whose members you want. It belongs between `workspaces/` and `/members`, not in the query string.

**Comment 2, blocking.** A `limit` of 5000 is outside the allowed range. This optional query parameter sets the number of items per page, with a minimum of `1` and a maximum of `1000`. Please lower it to `1000` or less. Dropping it altogether would give the default of `20` items per page.

**Comment 3, not blocking.** The request has no `anthropic-version` header. That header is an optional string on this endpoint, so leaving it out is permitted. The reference example does send `anthropic-version: 2026-10-21`, and I would follow it here.

**Comment 4, no change needed.** The authorization line is fine. Passing the API key as a Bearer token in the `Authorization` header matches the reference curl call.

The revised version that was approved:

```bash
curl "https://api.anthropic.com/v1/organizations/workspaces/$WORKSPACE_ID/members?limit=1000" \
    -H 'anthropic-version: 2026-10-21' \
    -H "Authorization: Bearer $ANTHROPIC_API_KEY"
```